**Q: I just opened my first design in Claude Design and keep seeing "artboard" and "layer." How do these fit together?**

Think of it as three levels. The design itself is a canvas, and that canvas is made up of artboards. Every artboard in turn holds layers, which are the individual pieces of content: text, shapes, and images are examples.

Layers can also nest, so one layer may hold other layers inside it. That nesting matters when you navigate Claude Design with a keyboard: pressing Return (Enter on Windows) on an artboard's title takes you inside to its layers, and pressing it on a layer that holds others takes you a level further in.